# Worked example: counting third-party Claude Code plugins when names are redacted

An administrator exports Claude Code OpenTelemetry events with default settings, so `OTEL_LOG_TOOL_DETAILS` is not set to `1`. The goal is to learn how many different third-party plugins are active, meaning plugins that are neither built in nor from official-tier marketplaces.

**First attempt: install events.** `claude_code.plugin_installed` shows which plugins get installed and from where, but for these plugins it omits `plugin.name` and `marketplace.name` by default. There is no name to group on. `claude_code.skill_activated` drops the same two attributes and reports `skill.name` as `custom_skill`.

**Second attempt: load events by name.** Claude Code emits one `claude_code.plugin_loaded` event per enabled plugin when a session starts. Suppose four sessions produce six such events for third-party plugins. Grouping on `plugin.name` gives one bucket of six, because both `plugin.name` and `marketplace.name` hold the literal string `third-party`.

**Working approach: load events by hash.** On `plugin_loaded`, `plugin_id_hash` still identifies each plugin by default. Grouping the six events on it might give:

| `plugin_id_hash` | Events |
| :- | :- |
| First value | 4 |
| Second value | 2 |

Two distinct plugins are present, one active in four sessions and the other in two.

**Comparison with the Analytics API.** On the Enterprise plan, `GET /v1/organizations/analytics/plugins` gives daily install and invocation counts for each plugin across Claude Code and Cowork, with grouping by user, RBAC group, or product. Any activity that arrives at Anthropic without a plugin name is combined into one aggregate `third-party` row, so that row doesn't separate the unnamed plugins.